The address mcp.creparser.com is where the component named Creparser Deals connects. It is one half of a pair: the other component, deal-review, is described as reviewing commercial real estate deal documents. Both are included in CREparser Deal Review, the plugin in the Claude marketplace that covers rent rolls, T12 operating statements, offering memoranda, loans and leases.